**Q: I heard the usage and cost reports we call from the Anthropic Ruby SDK are now marked legacy. What's the newer option, and can I break numbers down by parent organization?**

Version 2.2.0 of the Anthropic Ruby SDK (2026-10-23) added usage and cost reports by dimension, and it marked the older reports as legacy at the same time. The by-dimension reports are the newer option. That release also added support for message threads.

Parent organization support followed in version 2.7.0 (2026-11-09), which added both filtering and grouping by parent organization to the usage and cost reports. You need 2.2.0 for reports by dimension and 2.7.0 for the parent organization breakdown.